Linked billing, Anthropic's beta feature in which customers link a Claude Console organization to a platform's app and are billed directly, gives the platform partial visibility into spend. The platform sees each customer's usage and what that usage costs the platform. It never sees what the customer actually pays. Per-customer usage appears on the User profiles page in the Console, where the platform's spend is only what it paid on the customer's behalf.